**Bare `WebFetch` allow rule in `settings.json` (Claude Code)**

The bare `WebFetch` allow rule lets Claude fetch pages without a prompt while the sandbox allowlist stays unchanged:

```json
{
  "permissions": {
    "allow": ["WebFetch"]
  }
}
```

Because the rule adds no host to the allowlist, a sandboxed `curl` against a host outside that list still makes Claude Code prompt you for the host. Auto mode is the exception: there Claude names the host in the command's per-command allowed domains, and the classifier that reviews actions in auto mode evaluates it.